**Getting the dedicated search tools on native Claude Code builds**

On a native Claude Code build with embedded search, the dedicated Grep and Glob search tools are available to anyone who asks for them by name. The place to name them is the `--tools` flag. This started working in release 2.1.162 (June 3, 2026); in earlier versions the names were dropped without any message.